Hana's infrastructure team at a retailer reaches Claude through AWS and works with temporary AWS credentials. She copied a skill lookup command that points at `api.anthropic.com` with a Bearer API key, and it doesn't match how her environment is set up.

On Claude Platform on AWS, the Get Skill call goes to a regional host and is signed with SigV4, AWS's request signing, which curl performs through `--aws-sigv4`:

```bash
curl https://aws-external-anthropic.$AWS_REGION.api.aws/v1/skills/$SKILL_ID \
    -H 'anthropic-version: 2026-10-21' \
    --aws-sigv4 "aws:amz:$AWS_REGION:aws-external-anthropic" \
    --user "$AWS_ACCESS_KEY_ID:$AWS_SECRET_ACCESS_KEY" \
    -H "x-amz-security-token: $AWS_SESSION_TOKEN" \
    -H "anthropic-workspace-id: $ANTHROPIC_AWS_WORKSPACE_ID"
```

The region appears twice, in the hostname and in the signing string. The access key and secret go in `--user`, the session token in `x-amz-security-token`, and the workspace ID in the `anthropic-workspace-id` header.